During a permissions cleanup on Friday evening, an engineer at a travel-booking assistant company removed access to the bucket that holds clients' retained Claude conversations. Requests still succeed, and the team is tempted to leave the repair until Monday.

The fix can't wait. That bucket serves Enterprise Frontier Safeguards (EFS), in beta on Claude Models on Google Cloud (Google managed). When an EFS bucket becomes unavailable, the platform should restore access and tell its account team right away. Two time limits apply:

* **Up to 24 hours:** this is the grace period. After it, requests from the end customers who use that bucket are refused on the models that EFS covers.
* **72 hours:** records that can't be written within this time are lost.

The grace period may be shorter than 24 hours, so requests that work tonight show only that refusals haven't begun.